# The `anthropic_service_accounts` Data Source in the Anthropic Terraform Provider

The Anthropic Terraform provider manages an Anthropic organization and Claude Managed Agents resources as code. It is in public beta, and its only official source address is `anthropics/anthropic`. Among its data sources, which are Terraform blocks that read existing objects, is `anthropic_service_accounts`. This data source returns service accounts through a read-only list attribute named `items`.

Its schema lists no required arguments. It has two optional ones, `include_archived` and `max_items`, so a block with an empty body is enough to use it.

Every entry in `items` describes one service account with ten read-only attributes, all of type String. They fall into three groups:

| Group | Attributes |
|---|---|
| Identity | `id`, `name`, `description` |
| Role | `organization_role` |
| History | `created_at`, `created_by_actor_id`, `updated_at`, `updated_by_actor_id`, `archived_at`, `archived_by_actor_id` |

The three identity attributes differ in origin and purpose. The `id` is the service account's tagged ID. The `name` is a slug identifier that an admin chose. The `description` is free text, and it is optional, so a configuration should not count on every service account having one.

Because `items` and all of its nested attributes are read-only, a configuration reads these values and does not set them. The only values a configuration supplies to `anthropic_service_accounts` are the two optional arguments. Since the provider is beta pre-release software, Anthropic notes that there may be breaking changes that require updates to a configuration.